**Q: I'm new to Claude Managed Agents. I have several hundred documents to review, and pushing them through one agent feels wrong. Is there something built for jobs that split into lots of parts?**

Dynamic workflows are meant for that kind of job. The feature arrived on October 9, 2026, in beta with the `managed-agents-2026-04-01` beta header.

With it, the agent can write a workflow, which is a program that runs many agents in phases and then combines what they produce. The server executes that program in the background, and each execution is called a workflow run. The agent authors the program and the server runs it, so your part is to enable the feature on the agent through its `multiagent` field and say in the system prompt when a run should start.